The Slack × Claude Managed Agents app, an example for Anthropic's hosted runtime for stateful, tool-using agents, behaves the same after its move from claude-cookbooks to claude-quickstarts, according to the README left in claude-cookbooks. For people who set up the old version, the README lists three changes. The agent and environment are defined and created in a different way, the Anthropic webhook route is different, and configuration is read from a different file.